A new hire on a real-estate listings product is asked to confirm that the team's test suite is trustworthy before they compare two prompts on the Claude API. He opens the README, finds a tidy description of balanced categories and careful scoring, and is ready to sign off.

That is the wrong evidence. The suite is an eval, a set of cases run by a harness and scored by a grader, and an audit of it should inspect the actual code, config and data, leaving the README aside. He reads the harness and grader end to end, since both are code. He opens the config. For the cases, he writes a short script that loads all of them and reports category balance, duplicates and malformed rows, then reads a sample closely.